# Questions about a pending approval in Claude Managed Agents with async tools

These answers cover sessions created with `async_tools={"type": "enabled"}`, in which a tool call is waiting for a person's `user.tool_confirmation`.

**Is the agent paused while I decide?**
No. Only the call under review is held, and the rest of the agent's work proceeds. A custom tool written to ask a person has no stopping effect on it. The gate belongs on the action: set `always_ask` on the tool that performs it, or verify the approval in your code that performs it.

**Will the call do exactly what I reviewed?**
You are confirming its input. Other calls can alter files, the shell's working directory or its variables before yours runs.

**Do approvals run in order?**
Not necessarily. Allowing a later call can start it while an earlier call is still pending. The agent might also accomplish the same thing by other means before you respond.

**Why hasn't the agent explained what it is doing meanwhile?**
When a response also starts or waits for a script, its text might produce no `agent.message` event, and a reply may be delayed until a script gives output. Asking for a report in a message makes one more likely.

**The session hit its budget during the wait. Should I answer right away?**
Not if you want to keep that thread's scripts. At the budget, the server ends scripts it had paused for unread output, along with any script that calls again after its first budget error. A thread running only MCP Tasks has them cancelled and their scripts ended. Raise or remove the budget before any open call on the thread gets a result, which means before you answer yours.